**Q: What can an app do with users and groups once it has Zoom's SCIM2 permission?**

The Zoom classic OAuth scope is named `scim2`, and the classic scopes reference in the Zoom plugin for Claude (`partner-built/zoom-plugin` in anthropics/knowledge-work-plugins) describes it as "Call Zoom SCIM2 API". It is the only scope in the SCIM2 category and has eleven associated APIs. Six act on users: create, get, list, update, deactivate and delete. Five act on groups: create, get, list, update and delete. Deactivate a user is listed as its own API, separate from Delete a user, and groups have no deactivate API in the list.